Searching Recents for "5 %" or "§ 6" and then selecting every result could still pick up chats that matched only approximately, even after Claude Desktop v20.10192.0 (2026-12-29) reduced such near matches in third-party (3P) deployments. Anyone about to delete chats chosen with "Select all" needed to review the selected list first.